**Q: Keep hitting usage limits in Cowork. What can I change?**

Multi-step tasks in Claude Cowork use more than quick questions because every step Claude takes consumes tokens. Three habits help:

- **Combine related work.** Put it into one task instead of splitting it across several.
- **Separate unrelated work.** Open a new conversation for a different topic so that Claude isn't carrying extra context.
- **Say when you want something small.** If a quick answer is enough, tell Claude you don't need a file or finished deliverable.

The first two go together: group what belongs to the same job, and start fresh when the subject changes. To see how much you've used, check Settings > Usage.